**Decision guide: managed Code Review or claude-code-action**

Anthropic's AI-native SDLC playbook describes two ways to put Claude into pull request review.

*Choose the managed Code Review service if you want the fastest start.* An admin enables it and selects the repositories.

*Choose the claude-code-action if you need control of the pipeline* or want API calls routed through your own cloud agreement. It runs in your own CI, with model calls going through AWS Bedrock, Google Vertex or Microsoft Foundry where needed.

*Do you want Claude to fix review comments?* That loop runs through the claude-code-action. When a reviewer or the author tags @claude on a review comment, Claude addresses it and pushes the fix, and the PR thread keeps a record of both the request and the change. The managed service works differently: commenting `@claude review` there asks for a fresh review.

*Did Claude open the PR?* The playbook suggests going further and letting Claude babysit it. Teams wrap the loop in a custom slash command that sweeps unresolved review comments and failing checks, addresses them and pushes fixes, until the PR is green and only code owner approval remains.

*Should findings stop a merge?* In the playbook's design, findings neither approve nor block a PR on their own, and branch protection still requires approval from a code owner. The tech lead sets this human threshold. A platform engineer who does want a merge gate based on findings can read the severity counts, which the check run publishes as a machine-readable tally.